**Q: We have a lot of GitHub repos. Am I right that Code Review and PR Steward get switched on per repository?**

Yes. In Claude Ship, an admin turns on Code Review and PR Steward by repository, and does so in organization settings. That means the step needs an admin, and the choice is made for each repository. PR Steward is the agent that works on failing checks, merge conflicts and review feedback. The third part of Claude Ship, Claude Approvals, starts differently: it begins when a policy file is merged to the default branch. Note that a Claude Approvals policy can start billed reviews even where Code Review is off.